**Q: My long-running Claude API agent starts at low effort, and later needs more effort and an extra tool. Does the timing of those switches change the bill?**

It did in Anthropic's August 24, 2026 triage-agent test on Claude Sonnet 5 with the 5-minute cache, five sessions per arm at list prices. Both changes break the prompt cache. Switching from low to default effort and adding one tool mid-session, at requests 12 and 17, cost $0.95 USD per session. Making both together on the first request after the first compaction (the context summarization) cost $0.75 USD. An arm with no changes, at default effort throughout, cost $0.81 USD. The $0.75 arm undercut that baseline because of its early low-effort requests and second compactions in two no-change sessions, not because of caching.